**Amazon Location Service plugin for Claude: static docs only, or live API access too?**

It has both. For live API access, the Amazon Location Service plugin connects to the AWS MCP server. Alongside that connection, the plugin carries written material: reference documentation for authentication setup, SDK integration patterns and common pitfalls, plus detailed implementation guides for features such as dynamic map rendering and route calculation. The plugin is listed in the Claude plugin marketplace on claude.com, and its purpose is to guide developers through adding geospatial features to applications with Amazon Location Service.